**I've got the frontmatter of my plugin's settings file in a shell variable. My understanding is that plugin-dev's sample gets a value out with plain grep and sed, no YAML parser. Right?**

Right. In the plugin-settings skill's hook example for Claude Code plugins, `FRONTMATTER` holds the lines between the `---` markers of `.claude/my-plugin.local.md`, and the `enabled` setting is read like this:

```bash
ENABLED=$(echo "$FRONTMATTER" | grep '^enabled:' | sed 's/enabled: *//')

# Apply settings
if [[ "$ENABLED" == "true" ]]; then
  # Hook is active
  # ...
fi
```

`grep '^enabled:'` keeps the line that begins with the key, and `sed 's/enabled: *//'` strips the key and any spaces after the colon, leaving the value. The hook's logic then runs only when that value equals `"true"`.